# Telling several Claude Code terminals apart

Yuki keeps four Claude Code sessions open, one per client project, and has twice typed a request into the wrong window because they all look alike.

The `/color [color|default]` command sets the prompt bar color for the current session, so each window gets its own look:

```
/color orange
```

Eight colors are available: `red`, `blue`, `green`, `yellow`, `purple`, `orange`, `pink`, and `cyan`. Running `/color default` resets the bar, and running `/color` with no argument picks a random color. Because the command applies to the current session, Yuki runs it once in each of her four terminals.

When Remote Control is connected, the color syncs to claude.ai/code, so she sees the same cue there. The command is also available in non-interactive mode (`-p`).